**`response.usage` in the manual compaction threshold check**

`response.usage` supplies the token counts that a manual compaction loop compares with its threshold, the point at which chat history gets replaced by a summary. In the Claude Cookbook's Python example (November 2025), the input total adds `input_tokens`, `cache_creation_input_tokens` (cache writes) and `cache_read_input_tokens` (cache reads), falling back to 0 for the two cache fields. Output tokens are then added. `response` is the result of `client.messages.create` in the Anthropic SDK.

```python
usage = response.usage
total_input_tokens = (
    usage.input_tokens
    + (usage.cache_creation_input_tokens or 0)
    + (usage.cache_read_input_tokens or 0)
)
total_tokens = total_input_tokens + usage.output_tokens
```